A security team that watches Windows machines with endpoint detection sensors has a blind spot when Claude Code Desktop runs a session in WSL 2: processes in the WSL 2 utility VM are invisible to those Windows-side sensors. Observing in-distro processes and file activity calls for a Linux sensor inside the distribution, chosen and given its exclusions according to the vendor's WSL guidance. For a record of which tools Claude Code called during those sessions, set up OpenTelemetry events.